A theater's stage manager wants crew laptops in a video session to greet each other, answer a quick "are you there" check, and accept cues. Her volunteer programmer needs a simple message format. The sample delegate in the Zoom plugin's Windows command channel example for the Zoom Video SDK, in Anthropic's knowledge-work-plugins repository, shows a plain string protocol. In `onSessionJoin()` it broadcasts a greeting to all participants. A `ping` command is answered with `pong`, sent only to the sender. A command beginning with `action:` has that seven-character prefix removed, and the rest is treated as the action.

```cpp
void onSessionJoin() override {
    m_cmdHandler->SendToAll(L"hello");
}

void HandleCommand(IZoomVideoSDKUser* sender, const std::wstring& cmd) {
    if (cmd == L"ping") {
        m_cmdHandler->SendToUser(sender, L"pong");
    }
    else if (cmd.find(L"action:") == 0) {
        std::wstring action = cmd.substr(7);
        ProcessAction(action);
    }
}
```

In the sample, `ProcessAction` prints the action it receives.